**How to ask Claude to publish and protect a service with the ngrok plugin**

The ngrok plugin from the Claude marketplace takes its instructions as requests to Claude. The steps below draw on the example requests and tool names in ngrok's listing.

1. **Check where the endpoint runs.** The plugin works with endpoints on a laptop, on servers, in Kubernetes and across device fleets. Starting a tunnel from your own machine is an extra ability that the listing gives for Claude Code.

2. **Ask for a public address if the service needs one.** According to the listing, Claude can be asked to give a webhook or an n8n workflow a stable free public URL. A request might read: "Give my n8n workflow a stable public URL."

3. **Share a domain when there are two services.** Routing two services on one domain is another of the listed requests.

4. **Decide who gets in.** The listing says that Claude can put Google or Microsoft login in front of any app, or an IP allowlist, which is a list of the IP addresses permitted to connect. For example: "Put Microsoft login in front of this app."

5. **Know the names of the tools that create things.** Five of the plugin's tools have "create" in their names:
   - `gw_create_cloud_endpoint`
   - `gw_create_ip_policy`
   - `gw_create_ip_policy_rule`
   - `gw_create_secret`
   - `gw_create_vault`

The names cover cloud endpoints, IP policies, IP policy rules, secrets and vaults. An IP policy and an IP policy rule each have a separate creation tool.